**Two of our agents throw `only when the call's tool is a custom tool that the request defines`. Restoring a tool definition fixed one and not the other. Why?**

That Claude Messages API 400 error has two fixes, and the call's tool decides which applies. The path in the message points to the call's running result, so find out which tool that call used.

If it's a custom tool whose definition you removed from the request, put the definition back and keep it in every later request, even after the call has ended.

If it isn't a custom tool, such as the bash tool or the wait tool, its calls can't be async at all. In `messages`, replace the call's results with one final result, and send it once the tool has finished.